**Why is the usage line on "Rate Limit - Input Tokens" lower than what we send to the Claude API?** *We use prompt caching heavily, if that matters.*

It matters. That chart, on the Claude Console Usage page, plots the hourly maximum of *uncached* input tokens per minute, so tokens read from the cache are left out of the line. Two other metrics appear with it: your current input tokens per minute limit, and the cache rate, meaning the percentage of input tokens read from the cache.

The companion chart, **Rate Limit - Output Tokens**, has just two metrics: the hourly maximum output tokens per minute and your current output tokens per minute limit. Both charts describe a given rate limit, for example the limit for one model.